**Q: Shared a chat artifact with my org on Claude Team. How to undo?**

Click "Share" in the upper right corner of the artifact. In the Artifact shared modal that appears, click "Unshare." The steps are the same on Team and Enterprise plans, and they apply to legacy artifacts, made in a chat and shared with "Share & copy link."

Only the creator can unshare a legacy artifact, and it can't be transferred to someone else. Don't look for "Unpublish" to do this: that button is for chat artifacts made public with "Publish," which Free, Pro, Max, and Ultra plans offer.